Arjun's team has a script that scans test output after each shell command Claude runs. Now and then it receives nothing, always when a developer typed a follow-up message during a long test run.

The script is a `PostToolUse` hook, which checks a tool's output, in Claude Desktop on 3P (third-party). In version 20.24353.0 or later, if the user sends a message while a shell command runs in a Code session, the hook can run before the command ends and get no output.

The administrator prevents this by setting `CLAUDE_CODE_DISABLE_BACKGROUND_TASKS` to `1` in the `env` of Claude Code managed settings:

```json
{
  "parentSettingsBehavior": "merge",
  "env": {
    "CLAUDE_CODE_DISABLE_BACKGROUND_TASKS": "1"
  }
}
```

The `parentSettingsBehavior` line is needed if these are the device's first Claude Code managed settings. Without it they can replace Claude Desktop's policy, including the sandbox.